The PopHIVE Public Health Data plugin gained new datasets in the version described in its Claude marketplace listing. That version added data on hospital capacity, data on injury and overdose deaths, and data on youth mental health emergency department visits. These additions joined the plugin's other data on childhood immunization, respiratory disease and chronic disease prevalence.